**A developer hit a sign-in limit on our Claude apps gateway, but the message no longer says which setting caused it. Did the messages change?**

They did, in Claude Code 2.1.321 (November 9, 2026). Sign-in limit messages in Claude Code and on the `/device` page stopped naming gateway settings. The gateway's own log still names them, so look there.

That release improved two other Claude apps gateway messages. Error messages now show the gateway's address without any user name or password. The spend limit error now gives the reset in the user's local time, such as "resets 4pm (America/Los_Angeles)".